**Search and details tools in the Hugging Face listing**

The Hugging Face listing in the Claude marketplace provides access to Hugging Face Hub information, and seven of its ten tools are either search tools or details tools. Five are for search: `space_search`, `model_search`, `paper_search`, `dataset_search` and `hf_doc_search`. Two are details tools: `model_details` and `dataset_details`. Models and datasets each have both a search tool and a details tool, while `space_search`, `paper_search` and `hf_doc_search` have no matching details tool in the list.